**I'm new to Claude Code hooks. For an auto-approve hook, can I leave the matcher blank or put `.*` to keep things simple?**

Avoid both. A `PermissionRequest` hook that returns `"behavior": "allow"` answers permission requests on your behalf, and the matcher decides which tools it covers. With an empty matcher or `.*`, it would auto-approve every tool permission prompt, and that includes file writes and shell commands. Make the matcher as narrow as you can by naming only the tool you always allow. For example, `"matcher": "ExitPlanMode"` restricts approval to the tool Claude calls when it has presented a plan and asks to proceed, and Claude Code's other prompts are unaffected.